Marco is planning a travel itinerary service and has just linked his Claude Ultra plan to a Claude Console organization. He wants to try prompts in a browser, make direct calls from his server, and later hand longer research jobs to an agent. He wonders whether each step needs its own funding.

The monthly API credits included with Max, Ultra, and Team plans are usable only on the Claude Platform, and there they pay for four products:

- the Claude API
- Claude Managed Agents
- the Claude Agent SDK
- the playground in the Claude Console, at platform.claude.com/playground

Each step of Marco's plan fits that list. He can test itinerary prompts in the playground, call the Claude API from his server, and build the research agent with either Claude Managed Agents or the Claude Agent SDK, provided the usage happens in the linked organization.